Lucía works at a research firm that already pays for a specialist search engine she trusts. When Claude Code needs outside information, she runs queries in her browser and pastes the results into the terminal, because she'd prefer her own engine over the default.

Claude Code's built-in WebSearch tool runs its queries against Anthropic's web search backend. To use a different search provider, the route is to add an MCP server that exposes a search tool. An MCP server is an external server that Claude Code connects to in order to gain custom tools beyond the built-in set. Once Lucía connects a server that offers search through her provider, Claude has that tool to call and the pasting can stop. She can run `/mcp` in the session to see the exact names of the MCP tools.